Having Claude invoke tools from a script is not tied to Anthropic's containers, because the pattern generalizes. If the code runs locally in the developer's application, the approach is client-side direct execution. If it runs in a restricted container that the developer builds and maintains, it is self-managed sandboxed execution. If Anthropic handles containers and execution through the Claude API (code execution tool `code_execution_20260120` or newer), it is Anthropic-managed execution. All three implement programmatic tool calling.